A volunteer who runs the website of a gardening society knows which Zoom endpoint creates a webinar, but she is unsure what to put in the request itself: where the title goes, how to write the start time, and where the video options belong.

The webinars reference in the Zoom plugin from the anthropics/knowledge-work-plugins repository shows an example body for `POST /users/{userId}/webinars`:

```json
{
  "topic": "My Webinar",
  "type": 5,
  "start_time": "2024-01-15T10:00:00Z",
  "duration": 60,
  "settings": {
    "host_video": true,
    "panelists_video": true,
    "registration_type": 1
  }
}
```

Four fields sit at the top level: `topic`, `type`, `start_time` and `duration`. The start time is a timestamp written in the form "2024-01-15T10:00:00Z". The nested `settings` object holds `host_video`, `panelists_video` and `registration_type`. All of the values shown are sample data, so she replaces them with her own talk's title, time and settings.